**Pull request: add the shell backend for Claude's bash tool**

This change gives our Python service a bash process for running the commands Claude requests.

```python
class BashSession:
    def __init__(self):
        keys = ["ANTHROPIC_API_KEY", "ANTHROPIC_AUTH_TOKEN", "ANTHROPIC_IDENTITY_TOKEN"]
        unset = [arg for key in keys for arg in ("-u", key)]
        self.process = subprocess.Popen(
            ["/usr/bin/env", *unset, "/bin/bash"],
            stdin=subprocess.PIPE,
            stdout=subprocess.PIPE,
            stderr=subprocess.STDOUT,
            start_new_session=True,
            text=True,
        )

    def restart(self):
        self.process.kill()
        self.process.wait()
        self.__init__()
```

**Credentials.** Bash starts through `/usr/bin/env`, with one `-u` flag for each of the three Anthropic variables. Commands that Claude requests therefore don't inherit the API key, the auth token or the identity token.

**Error output.** Redirecting stderr with `subprocess.STDOUT` merges it into stdout in sequence. When a command fails halfway, Claude receives the error message where it occurred among the surrounding lines.

**Restarts.** Claude can send a bash `tool_use` block whose input sets `restart`. The handler then skips command execution, calls `bash_session.restart()` and returns "Bash session restarted" as the result. The method kills the process, waits for it to exit and runs `__init__` again, so the replacement shell has the same variables unset.

**Tool version.** Requests declare `{"type": "bash_20250124", "name": "bash"}`. This is the current version and the one intended for new integrations. It works without a beta header on all current Claude models and on every model back to the retired Claude Sonnet 3.7. We did not use `bash_20241022`, because it runs only on the retired October 2024 Claude Sonnet 3.5 model, needs the header `anthropic-beta: computer-use-2024-10-22`, and lives only in the SDK's beta namespace.

**Not included.** The timeout that kills a hung shell and its children is still required and follows in a separate change.